**Mantic in the Claude marketplace**

Mantic is a forecasting entry in the Claude marketplace, where it carries the tagline "Explore judgemental forecasts" and offers an "Add to Claude" button. Its listing describes five things that Mantic helps users do: find forecasting questions, inspect probabilistic forecasts and their reasoning, explore curated dashboards, review historical forecasts, and examine cumulative probability distributions. A probabilistic forecast is one that expresses an outcome as a probability and not as a single certain answer.

Below that description, the listing names 24 tools. They fall into a handful of subject areas: forecasts, drafts of forecasting questions, scenarios, dashboards and search. The tools appear by name only, so the groupings come from the words in each identifier.

One of these areas goes beyond the five activities in the description, none of which mentions writing new questions. Six of the 24 tools concern question drafts:

- `draft_questions`
- `create_question_draft`
- `get_question_draft`
- `list_question_drafts`
- `replace_question_draft`
- `create_question_from_draft`

Two of these names are easy to confuse. In `create_question_draft` the object being created is the draft, while in `create_question_from_draft` the object is a question and the draft is its starting point. The singular and plural forms also differ: `get_question_draft` names one draft, and `list_question_drafts` names several.